**Q: I'm new to equity research and someone handed me a "football field" made with Anthropic's initiating-coverage skill. How do I read it? What are the two vertical lines?**

Each horizontal bar stands for one valuation method and runs from that method's low price per share to its high price per share, with a dollar label at both ends. Task 4 of the initiating-coverage skill, in Anthropic's financial-services repository, builds the chart this way. In the skill's sample data, for instance, the DCF Analysis bar runs from $48 to $62.

Two vertical lines cross the bars. The red dashed line marks the current share price, and the black solid line marks the target price. The sample data places them at $50 and $55, so a reader can see where both prices fall within each method's range.